`max_tokens`, spelled `maxTokens` in the Java and PHP SDKs and `MaxTokens` in the C# and Go SDKs, has to cover the thinking that Claude Sonnet 5.6 does as well as its reply. Thinking can use up the whole allowance before an answer appears, and this is most likely when effort, the parameter that controls token spending, is set to `max`. Two fixes exist: choose a lower effort level, or increase the limit, which goes up to 128,000 tokens. Stream the response when the limit is large.